Content profiles are covered by four tools in a brand analytics plugin for Claude: `create_content_profile`, `get_content_profile`, `list_content_profiles` and `update_content_profile`. Internal links appear in two other tool names, `suggest_internal_links` and `update_draft_internal_links`, while titles and meta descriptions appear in `suggest_title_and_meta_descriptions`. Each of these seven tools is named in the Claude marketplace listing for the Conductor MCP server.